# Questions about timing: connectors and Security Guidance in Claude Tag threads

In Claude Tag, a connector supplies Claude's credential for a tool, and a plugin supplies packaged skills. The two reach Slack threads on different schedules.

**I added a connector while a thread was running. Does that thread get it?**
Yes, if the connector uses a key or token: such a connector works in threads that predate it. Threads started afterward pick up new connectors on their own.

**I added the Security Guidance plugin at the same time. Is that thread's code now reviewed?**
No. Anthropic's **Security Guidance** plugin reaches new threads in the channels it covers, and a thread in progress keeps the plugins it began with. Start a fresh thread to get it.

**Was the plugin already running before I added it?**
It wasn't. Security Guidance is off by default until someone adds it, either from the **Skills and plugins** tab or from a bundle's page.

**Once it's on in a channel, when does it first act?**
During editing. As Claude changes files, it is warned about risky patterns.

**When are the accumulated changes reviewed?**
On a commit, on a push, and when Claude finishes a reply. At each of those moments the plugin checks the code changes in the session's repository, and Claude either addresses what was found or reports it in the thread.

**Can a finding hold up a merge?**
Not through the plugin, which lets commits and pushes proceed. To make review a requirement before code merges, set up branch protection and required checks in the repository.